To give a Claude Managed Agents session (beta) a task and print the reply in Python, listen first, send second, and stop once the session idles or reports an error. Reply text sits in `event.content`, in blocks of type `text`.

```python
with client.beta.sessions.events.stream(session.id) as stream:
    client.beta.sessions.events.send(
        session.id,
        events=[
            {
                "type": "user.message",
                "content": [{"type": "text", "text": "List the failing tests"}],
            },
        ],
    )
    for event in stream:
        if event.type == "agent.message":
            for block in event.content:
                if block.type == "text":
                    print(block.text, end="")
        elif event.type in ("session.status_idle", "session.error"):
            break
```

Listening is done by `client.beta.sessions.events.stream`, and `client.beta.sessions.events.send` delivers the `user.message`.